**Four beliefs about multiagent orchestration, corrected**

Each claim below sounds plausible for Claude Managed Agents (beta), where a lead agent's `multiagent` block lists saved agents under `subagents.predefined_agents` for direct delegation and under `workflows.predefined_agents` for background workflows.

**"Any update to the lead refreshes its subagents."** Only an update that sends the list can move a pin. Leave `predefined_agents` out and the versions pinned earlier remain. To delegate to a newer version, update the lead so that `subagents.predefined_agents` references that version.

**"Twenty is the total number of agents that can work in a session."** The figure is a cap on unique agents in one list. `subagents.predefined_agents` may hold 20, and `workflows.predefined_agents` may hold its own 20. The lead may also call multiple copies of a subagent, bounded by the session's thread limit.

**"Trimming each definition's MCP servers restricts every delegate."** Declaring only the needed servers limits an agent that has a definition. An inline agent, which is defined on the spot and not saved, cannot be limited that way. Allowing only listed agents takes this setting under both `subagents` and `workflows`:

```json
{ "inline_agents": { "type": "disabled" } }
```

Each of the two lists then needs at least one agent.

**"A vault credential's URL must equal the server URL character for character."** When MCP calls fail to authenticate, check that the credential's `mcp_server_url` and the agent's `mcp_servers[].url` refer to the same server, but remember that both are normalized first. Scheme and host become lowercase, while default ports and trailing slashes are stripped. Capital letters in the host, an explicit default port or a final slash are harmless. A changed path, another subdomain or a non-default port prevents the match.